**Bug diary: the parameter that never left the TypeScript client**

*Starting point.* An undocumented parameter, `baz`, worked on `client.messages.create()` in the Anthropic TypeScript SDK. A `// @ts-expect-error` comment above it satisfied the compiler, and the library doesn't check at runtime that a request matches its type. Extra parameters usually travel in the body of a `POST` request or the query of a `GET` request.

*Symptom.* The same technique on `client.messages.batches.retrieve()` raised no error and had no effect.

*Cause.* That method has no query or body parameters of its own. On such calls, and on `DELETE` requests, the SDK silently drops extra parameters.

*Fix.* The value goes in the `query` request option, passed as the last argument:

```typescript
const batch = await client.messages.batches.retrieve(id, {}, { query: { baz: "value" } });
```

A `body` option exists for the same purpose, and the `headers` option adds headers.

*Second bug.* For consistency, the create call was then rewritten to use a request option as well:

```typescript
await client.messages.create(
  {
    max_tokens: 1024,
    messages: [{ role: "user", content: "Hello, Claude" }],
    model: "claude-opus-5-6"
  },
  { body: { baz: "undocumented option" } }
);
```

This version loses `model` and `messages`, because `body` replaces the whole request body. The change was reverted to the `// @ts-expect-error` form. The `query` option behaves in a similar way: it replaces whatever query parameters the method sends, so those have to be repeated inside it.

*Reading the result.* Undocumented properties in the response need no workaround at runtime, since the SDK neither validates nor strips them. Only the compiler objects, and a cast to the required type or `// @ts-expect-error` on the response object settles that.